**Should I disable the web fetch cache everywhere?**

*I heard that the Claude API web fetch tool caches what it retrieves. My instinct is to turn that off for every request, just to be safe. Is there a setting, and is that a good default?*

The setting exists, but it shouldn't be your default. Versions `web_fetch_20260309` and later accept `use_cache: false`, which bypasses the fetch cache:

```json
{ "type": "web_fetch_20260318", "name": "web_fetch", "use_cache": false }
```

Use it in only two situations: the user asks for fresh content, or the page changes quickly, as a live scoreboard does. For stable pages such as a reference article, leave it out. Check your version as well, because `web_fetch_20260209` predates `web_fetch_20260309`, where support for the option begins.